An hour before a client demo, Daniel finds that the meeting embedded in his real-estate iPhone app will not open. He needs a quick check before he starts reading long documents.

The `zoom-meeting-sdk-ios` skill, part of the partner-built Zoom plugin for Claude, links under Operations to `RUNBOOK.md`, described as a "5-minute preflight and debugging checklist." That fits his deadline. If the checklist does not settle it, the skill's Start Here list links further files. `troubleshooting/common-issues.md` covers common problems, `references/environment-variables.md` covers environment variables, and `references/versioning-and-compatibility.md` deals with versions. For a review of the design, Daniel can open `concepts/lifecycle-workflow.md` and `concepts/architecture.md`, or compare his code with the example in `examples/join-start-pattern.md`.